Smart Embed events can fail to arrive in a Zoom Contact Center web integration. The Contact Center web troubleshooting guide of the Zoom plugin, partner-built and kept in Anthropic's knowledge-work-plugins repository, attributes this to the postMessage listener: its filtering on message origin and type is missing or incorrect. The guide's fix is to implement strict message handling and to respond to the required init and search events.